One credential serves two places in this Python setup for custom tools in a Claude Managed Agents (beta) self-hosted sandbox. The `AsyncAnthropic` client receives the environment key as `auth_token`, and `EnvironmentWorker` (the SDK worker) receives the same value as `environment_key`. The key is read from `ANTHROPIC_ENVIRONMENT_KEY`, while the environment ID is read from `ANTHROPIC_ENVIRONMENT_ID`. The name `get_order_status` refers to a tool you wrote.

```python
key = os.environ["ANTHROPIC_ENVIRONMENT_KEY"]
env_id = os.environ["ANTHROPIC_ENVIRONMENT_ID"]
async with AsyncAnthropic(auth_token=key) as client:
    await EnvironmentWorker(
        client,
        environment_id=env_id,
        environment_key=key,
        workdir="/workspace",
        tools=lambda env: [*beta_agent_toolset_20260401(env), get_order_status],
    ).run()
```